Existing data and new records fare differently when a Claude Platform workspace's key management service is unreachable. New records that Anthropic cannot encrypt in that period are not retained. Existing stored data is left as it was, though once the key stops working, the part it protects cannot be decrypted by Anthropic before the service is reachable again. These rules cover workspaces encrypted with a customer-managed key (CMEK), a key the organization holds in AWS KMS, Google Cloud KMS or Azure Key Vault.